An admin planning to keep a Claude Platform workspace's data in customer-owned storage, encrypted with a customer-managed key (CMEK), has something to do before attaching that key. The organization needs a connected storage destination first. A workspace on Anthropic-managed storage skips this and needs nothing further once the key is attached. The place to make the connection is labeled **Storage destinations**.